**Does the Opus 4.5 retirement date hold on every platform?**

*I have January 22 on my calendar. We call the model through the Claude API and also through a cloud provider.*

That date is confirmed for one of the two. On November 23, 2026, Anthropic announced the deprecation of Claude Opus 4.5, with retirement on the Claude API scheduled for January 22, 2027. It covered both model IDs:

```
claude-opus-4-5-20251101
claude-opus-4-5
```

For your cloud provider traffic, look up the dates that apply to that platform under Model deprecations instead of reusing the Claude API date. The recommended migration was to Claude Opus 5.5.